**Q: Honest question from someone writing a first MCP client: why did a single error number need a whole proposal? What was breaking?**

Clients couldn't reliably tell that a resource was missing. When the Model Context Protocol proposal SEP-2164 was created on 2026-01-28, the code depended on which SDK the server was built with: `-32002` from C#, Rust, Java, Go or PHP, `-32602` from TypeScript, `-32603` from Kotlin, `0` from Python, and whatever the implementor picked in Ruby or Swift.

A client that wanted to separate "resource not found" from other failures had to handle every variant. SEP-2164 addressed that by standardizing on `-32602` (Invalid Params). For your client, it says both `-32602` and `-32002` SHOULD be handled as resource not found during the transition.